**Troubleshooting entry: the Java backend changed, but the model ID did not**

**Situation.** A Java service that uses the Anthropic SDK switched its client from `GoogleCloudBackend` to `VertexBackend`. Its configuration still holds the model ID `claude-haiku-4-5-20251001`.

**What the switch means.** The two Java classes belong to different offerings. `GoogleCloudBackend` is the client for Claude Models on Google Cloud (Anthropic managed), and `VertexBackend` is the client for Claude Models on Google Cloud (Google managed). The same naming rule holds in every Anthropic SDK. A client name that contains `GoogleCloud` means Anthropic managed, and one that contains `Vertex` means Google managed. Go writes both words in lowercase.

**What is wrong.** The configured model is earlier than Claude 4.6, and such models have a different ID on each offering. The Anthropic managed offering takes the Claude API ID unchanged. The Google managed offering takes that ID with `@` in place of the hyphen before the snapshot date, which is the date at the end of the ID.

**Fix.** Update the ID to match the backend:

```text
GoogleCloudBackend   claude-haiku-4-5-20251001
VertexBackend        claude-haiku-4-5@20251001
```

Only the last hyphen changes, and the hyphens inside `claude-haiku-4-5` stay.

**When no change is needed.** Claude 4.6 and later models use their Claude API IDs on both offerings, so leave those IDs alone.

**One more check.** Feature support is documented separately for the two offerings. For each feature that the service relies on, open that feature's documentation page and read its **Availability** section, which names each offering that supports the feature. Confirm that Claude Models on Google Cloud (Google managed) is among them.